A data scientist has a Python notebook that labels customer reviews for a furniture retailer. It uses the standard `Anthropic()` client, and the retailer now wants the calls to go through its Google Cloud project with Google credentials and Marketplace billing.

Claude Models on Google Cloud (Anthropic managed), the Anthropic-operated Claude API reached through Google Cloud, has its own Python client, currently in beta. It installs through the `google_cloud` extra of the `anthropic` package:

```bash
pip install -U "anthropic[google_cloud]"
```

```python
from anthropic import AnthropicGoogleCloud

client = AnthropicGoogleCloud()
```

The latest release is the one to use. The client reads the project from `ANTHROPIC_GOOGLE_CLOUD_PROJECT` and the workspace ID from `ANTHROPIC_GOOGLE_CLOUD_WORKSPACE_ID`, or from the `project` and `workspace_id` constructor arguments. After construction, the notebook calls `client.messages.create(...)` as it would on `Anthropic()`.